# Worked example: improving the MCP docs without organization membership

Priya reads the Model Context Protocol (MCP) documentation and finds two things: a broken link, and a versioned guide whose explanation she wants to rewrite substantially. She is not a member of the `modelcontextprotocol` GitHub organization. That matters, because the specification repository (github.com/modelcontextprotocol/modelcontextprotocol) lets only organization members open pull requests.

**The broken link.** A broken link counts as a small fix, as do typos and small specification bugs. Priya opens an issue through the "Report a bug" form, describes the correction, and is done.

**The rewrite.** This goes beyond a small fix, so she raises it on Discord in the channel of the relevant working group. Had no group fit, she would have used `#general`. A member or maintainer could pick the idea up at this point, but Priya wants to write the text herself, so she continues:

1. She pushes a branch to a fork. A working group repository that she can write to would serve equally well.
2. She edits under `docs/docs/draft/`, the place for fixes to the versioned guides. A fix to the specification would go under `docs/specification/draft/`. She leaves the dated folders alone, since they hold released versions.
3. She limits the branch to one concern, the rewrite.
4. She links the branch in the channel and asks a member or maintainer to open a pull request crediting her.

If Priya stays active on issues or in working groups and interest groups, she can become a member herself. The contributor ladder's Member role lists what is required and who sponsors newcomers, and members submit changes by following the repository's CONTRIBUTING.md.